**From a prototype file to a real application**

A solo founder named Tomás has spent weeks shaping a booking app idea inside Figma. Some of the work sits in Figma Design files and some in Figma Make files. He wants to stop prototyping and build the version that customers will use, without copying material out of each file by hand.

The Figma MCP server, offered as the Figma connector in the Claude marketplace, can retrieve code resources from both kinds of file: Figma Design and Figma Make. The connector's listing presents this retrieval as the way to "turn your ideas into production apps."

Since both file types are covered, all of Tomás's work is within reach of one connector. He adds it to Claude and uses the server to retrieve the code resources from his Design and Make files as material for the production build.